**I'm worried Claude Code's auto-update will swap versions in the middle of a long session and wipe my prompt cache. Can that happen, and can I control the timing?**

It can't happen mid-session. Auto-update fetches new versions in the background, but a downloaded version is applied only the next time you launch Claude Code. An upgrade typically changes the system prompt or tool definitions, so its cost to the prompt cache (the API's reuse of already processed request content) shows up as an uncached first turn after you restart. To decide for yourself when upgrades apply, set this environment variable:

```
DISABLE_AUTOUPDATER=1
```